A training coordinator keeps his course notes in OneNote and wants Claude to turn them into a lesson outline. Claude locates the file but reports that it cannot open it, so he starts retyping paragraphs into the chat.

The Microsoft 365 connector in Claude Desktop (Claude for Government) lets Claude read and search OneDrive and SharePoint files, but OneNote is an exception. Claude can find a OneNote file, yet it cannot open OneNote notebooks or read their pages.

A PDF copy gets around the limit. The coordinator exports the pages he needs from OneNote as a PDF and saves that PDF to OneDrive or SharePoint. Claude can read it there through the connector, and he then asks for the outline based on the PDF.